**The `CommandHandler` class in the Zoom plugin's Linux example**

`CommandHandler` is the C++ class that wraps the Zoom Video SDK command channel in the partner-built Zoom plugin's Linux example (Anthropic's knowledge-work-plugins repository). `SendToAll` and `SendToUser` must be called from the GLib main thread, while `SendToAllFromBackground` is thread-safe. `IsConnected` reports connection status, `OnCommandReceived` and `OnConnectResult` are called from the delegate, and `SetMessageHandler` stores a callback.

```cpp
bool SendToAll(const std::string& command);
bool SendToUser(IZoomVideoSDKUser* user, const std::string& command);
void SendToAllFromBackground(const std::string& command);
bool IsConnected() const { return m_connected; }
void OnCommandReceived(IZoomVideoSDKUser* sender, const char* command);
void OnConnectResult(bool success);
using MessageCallback = std::function<void(IZoomVideoSDKUser*, const std::string&)>;
void SetMessageHandler(MessageCallback callback) { m_callback = callback; }
```